The Anthropic Python SDK method `client.messages.count_tokens` is called on an `Anthropic()` client with two arguments, `model` and `messages`. It reaches the Claude API's `count_tokens` endpoint and returns a response whose `input_tokens` attribute holds the count. Counts are model-specific, so `model` should match the model used for inference, here `claude-opus-5-6`.

```python
from anthropic import Anthropic

client = Anthropic()
text = "List three ways to shorten this paragraph."
resp = client.messages.count_tokens(
    model="claude-opus-5-6",
    messages=[{"role": "user", "content": text}],
)
print(resp.input_tokens)
```